**Q: Someone on my team forwarded "How Claude Code works in large codebases: Best practices and where to start." Is that a standalone post or part of something bigger?**

It belongs to a series. Anthropic dated the article May 14, 2026, and published it as part of "Claude Code at scale," which it described at the time as a new series covering best practices for engineering organizations building with Claude Code at enterprise scale. The article's starting claim is that the most successful Claude Code deployments share a set of recognizable patterns, and it names three areas where those patterns appear: configurations, tooling and org structure. Its intended readers are engineering organizations working at enterprise scale, including teams that are still considering whether to adopt Claude Code.